**Q: Our repo mixes several languages, and some functions share the same name. How can Claude Code avoid grabbing the wrong one?**

Give it a language server protocol (LSP) integration. LSP is what powers "go to definition" and "find all references," and most large-codebase IDEs already have one running. Anthropic's May 2026 large-codebase article says that surfacing LSP to Claude gives it symbol-level precision: it can follow a function call to its definition, trace references across files, and distinguish between identically named functions in different languages. Without LSP, Claude pattern-matches on text and can land on the wrong symbol. Anthropic calls LSP integration one of the highest-value investments for multi-language codebases.